**Is there a way to have a cheap model do the work but ask a smarter one for help?**

*I'm running an agent on the Claude API with a fast model to keep costs down. It's fine most of the time but makes poor strategic choices. Can it phone a friend?*

Yes. The Claude API has a server-side tool for this, the advisor tool, which is in beta. It pairs two models on one request. The executor is the faster, lower-cost model, and the advisor is a higher-intelligence model that supplies strategic guidance mid-generation, meaning while the executor is still producing its response. You enable it by adding a tool of type `advisor_20260301` to the request. Choose an advisor at least as capable as your executor, because the API rejects other pairings.